**Code execution tool: operating system, architecture and Python version**

The code execution tool of the Claude API runs Claude's Bash commands and file operations in a secure container. That container is Linux-based, its architecture is x86_64 (also called AMD64), and its Python version is 3.11. The environment was designed specifically for executing code, with Python as its main focus.